Test access is what an Anthropic reviewer requests when an MCP connector in the Claude directory has been escalated to Verified review and the connector needs sign-in. The request arrives by email, sent from the reviewer to the connector's author. Verified review is the slower review in which reviewers run a functional test of each tool, and Anthropic may apply it to listings flagged as highly useful to Claude users.